# Private suggestions in Claude Tag

Claude Tag is Claude working inside Slack. In a channel whose **How Claude participates** setting is on its default option, **Respond automatically**, Claude may reply to a message it judges warrants a reply even though nobody tagged it. The **Always awake** option produces replies in the same way and adds one thing: Claude keeps reading the channel however quiet or busy it gets.

One form of unprompted help is an offer to take a concrete next step left open in a thread. Claude can make that offer as a private suggestion, a card posted in the thread that a single person in the channel can see. The card carries the label "From Claude, only you can see this", states what Claude offers to do for that person, and has two buttons.

The buttons differ in what the rest of the thread sees:

- **Yes, do it** turns the suggestion into your request, and Claude starts on it in the thread. The card disappears. A message visible to everyone in the thread then says that you accepted the suggestion and quotes it.
- **No thanks** removes the card, and Claude posts nothing.

The offer is therefore private only until you accept it. Accepting makes the suggestion's wording visible to colleagues in the thread, and declining adds no message there.

A suggestion does not wait indefinitely, because it expires after a day. If you still want the work done after that, @-mention Claude in the thread and ask for it.